Halfway through a code review run, a tech lead realizes two things. The agent needs a design document she forgot to include, and it is looking at the wrong codebase.

In Claude Managed Agents, a session's `resources[]` can attach three kinds of resource: `memory_store`, `file` and `github_repository`. They follow different timing rules. File resources can be added to or removed from a running session, so she can hand over the design document right away.

The codebase is harder to fix. Memory stores and repositories attach only when the session is created. A repository's token can be rotated later, but mounting a different repository means starting a new session. Her practical course is to create a new session with the correct `github_repository` in `resources[]`, along with any memory store she wants the agent to have.